**All I have is the URL of a remote MCP endpoint. What are the steps from there to a Claude answer in C#?**

Combine the Anthropic C# SDK's implementation of `IChatClient` (an interface from `Microsoft.Extensions.AI.Abstractions`) with the MCP C# SDK, `ModelContextProtocol`. Import `ModelContextProtocol.Client`, open an `McpClient` over an `HttpClientTransport` that points at your URL, put the result of `ListToolsAsync()` into `ChatOptions.Tools`, and pass those options to `GetResponseAsync`:

```csharp
using Anthropic;
using Microsoft.Extensions.AI;
using ModelContextProtocol.Client;

AnthropicClient client = new();

IChatClient chatClient = client.AsIChatClient("claude-opus-5-6")
    .AsBuilder()
    .UseFunctionInvocation()
    .Build();

McpClient learningServer = await McpClient.CreateAsync(
    new HttpClientTransport(new() { Endpoint = new("https://learn.microsoft.com/api/mcp") }));

ChatOptions options = new() { Tools = [.. await learningServer.ListToolsAsync()] };

Console.WriteLine(await chatClient.GetResponseAsync("Tell me about IChatClient", options));
```

Replace the `Endpoint` value with your server's address. The listed MCP tools go into `Tools` directly.